"Building with Claude in Europe: Agent Fundamentals" is a webinar presented by Anthropic and Mesh-AI and offered on demand. Its listing describes it as "a technical deep-dive into building production-ready AI agents with Claude." Three broad topics make up the program: the fundamentals of agentic AI, real-world deployments across European customers, and how to evaluate and deploy agents safely, at scale. The featured speakers are Adriaan Engelbrecht of Applied AI at Anthropic and Steve Bryen, CTO at Mesh-AI.